**Which chores for Claude Platform on AWS happen in the AWS Console itself? I'd like a new API key and an extra workspace for a side project.**

Both can be done there. API keys are managed in the AWS Console under **Claude Platform on AWS → API keys**; the Claude Console at `platform.claude.com` has no **API keys** page for Claude Platform on AWS. For the workspace, the AWS Console has a **Workspaces** page where you can create additional workspaces, rename one, or archive one. Workspaces have other routes as well: the Admin API workspace endpoints, or the Claude Console **Workspaces** page when you're signed in with the Admin role. Each workspace is bound to a single AWS region.